While reviewing a draft Agent Skill for Claude, an author might come across a passage that holds true only for a certain period. There are two acceptable ways to handle it before sharing the Skill. The first is to delete the passage so that the Skill carries nothing time-sensitive. The second is to move it out of the regular instructions and into a dedicated part of the Skill, called the "old patterns" section.